**`ANTHROPIC_API_KEY` in a repository's `.claude/settings.json`**

`ANTHROPIC_API_KEY` can be set in the `env` block of a repository's `.claude/settings.json`:

```json
{
  "env": {
    "ANTHROPIC_API_KEY": "<key from a Console organization>"
  }
}
```

When the key comes from a Claude Console organization, the Claude Code session can stop applying the server-managed settings it had, because that key doesn't receive your Team or Enterprise organization's centrally delivered settings. Deploy `forceLoginOrgUUID` or `forceLoginMethod` through device management to have Claude Code refuse sessions that use `ANTHROPIC_API_KEY` when they start.